`cache_read_input_tokens` appears in Claude API responses, and a nonzero value there is one sign that prompt caching is healthy. It supplies one of three checks in the quick health check. The remaining two concern how the request is built: cache breakpoints must be set, and the cached prefix must contain no dynamic content. In a cost-reduction search, all three checks are run first and then repeated after every model or effort decision.